**Q: Once Claude for Manufacturing finds what's missing from an RFQ, do I have to turn its notes into something I can actually send the customer, or does it handle the wording?**

It handles the wording, and you do the sending. The customer-inquiry-intake skill in Anthropic's Claude for Manufacturing plugin drafts the questions as one clear list written as an email the estimator can send. The questions come in the order a person would ask them, with enough context that the customer can answer without opening the file again. The skill avoids handing over bare field names, and explains why: "A bulleted list of field names is a to-do list. A short note is what gets the answer back today."